A † beside a fund's health flag, with a single line beneath stating that the platform flagged it and that it is not a recommendation, shows whose finding the flag is. It belongs to the connected platform and describes the portfolio's holdings as they stand, so Claude is told to credit the platform when reporting it. This format is set by the fund-health rules, `partials/rules/fund-health.md`, of Anthropic's Claude for Financial Advisors plugin.